While mapping an unfamiliar backend, a contractor needs to record two things: how well he grasps each component, and what kind of link joins one component to another. The concept-map template of the playground skill, in the Playground plugin of Anthropic's anthropics/claude-plugins-official repository, assigns a control to each. In the playground, a self-contained interactive HTML file, every concept is a node and every relationship is an edge. A node's knowledge level is set with a click-to-cycle button in the sidebar list, which steps through Know → Fuzzy → Unknown. The connection type is chosen with a selector before the edge is drawn; the template's examples are calls, depends on, contains and reads from. To show a service reading a database, he selects "reads from" first and draws the edge afterwards.